# How to Adjust an MCP Setup for Claude Code 2.1.323

MCP servers supply Claude Code with additional tools. Three changes in Claude Code 2.1.323 affect how it connects to them, approves them and signs in to them. The steps below cover each one.

**Step 1: Review any use of `MCP_SDK_GENERATION`.** The v1 MCP client is removed in this release. The setting below therefore no longer selects it:

```bash
MCP_SDK_GENERATION=v1
```

With this value, Claude Code runs the v2 MCP client in a compatibility mode. That mode uses an earlier handshake and relaxed OAuth sign-in checks.

**Step 2: Compare approval entries with server names.** Project MCP servers are the ones defined in `.mcp.json`. Their approvals now match the server's exact name. If an approval entry was written in another spelling, Claude Code asks for approval again, so a repeated prompt after upgrading is a reason to check how the entry is spelled.

**Step 3: Be present when Claude finishes a sign-in.** Claude has a tool for completing an MCP server sign-in. As of 2.1.323, that tool asks you to confirm, and neither bypass mode nor auto mode skips the question.

**Step 4: Use `/mcp` where no prompt is possible.** In some situations nobody can be asked, with `dontAsk` mode as the changelog's example. Finish the sign-in there with the slash command:

```
/mcp
```

The first step matters only if the variable is set to `v1`. The second is specific to project servers, and the last two apply when a server requires a sign-in that Claude tries to finish.